**Two of our older Claude API jobs broke ten days apart in late April 2026, and we hadn't deployed anything. What changed on Anthropic's side?**

Two retirements match that timing. On April 20, 2026, Anthropic retired Claude Haiku 3 (`claude-3-haiku-20240307`), and from that date every request to it returned an error. On April 30, 2026, the 1M token context window beta (`context-1m-2025-08-07`) was retired for Claude Sonnet 4.5 and Claude Sonnet 4, so requests to those two models that exceeded the standard 200k-token context window returned an error.

The scopes differ. The Haiku 3 failure covered all requests, while the Sonnet failure was tied to request size. Check the model ID in the first job and the token count in the second.